A user who paused setup of Anthropic's `regulatory-legal` plugin does not have to repeat earlier answers on returning. Claude is instructed to name the part of the interview where the user stopped, confirm that previous responses were kept, and offer a choice between continuing from there and beginning again. This happens when the setup command from the `claude-for-legal` repository is re-run and detects a paused configuration:

```
/regulatory-legal:cold-start-interview
```